**Wait or rerun: missing answers on a pull request**

When Claude Approvals lacks an answer from Code Review or a classifier on a GitHub pull request, you either wait or rerun the check. Rerunning is right when a classifier produced nothing or never ran, which shows as **A classifier had no result**, **A classifier has not run**, or a named form such as **repo/change_risk has not run**. Waiting is enough when the result is still coming, which the check signals with **Waiting for Code Review**, **Waiting for repo/change_risk** or **Waiting for classifiers**.